Three kinds of data are kept out of binder design sessions by a promise the declaring organisation makes: patient-derived sequences, protected health information and customer-level clinical data. Alongside that promise sits another, to confine use of the grant to the categories the organisation declared to the program. Both appear in the exclusions paragraph of the template statement that Anthropic publishes with the Binder Gauntlet guide, in the GitHub repository anthropics/life-sciences.